**The ended state of a workflow run**

Ended is the final state of a workflow run, the execution of an agent-written program that runs many agents in Claude Managed Agents (beta). A running run reaches it in five ways: the workflow completes, the agent stops the run, the run fails, the run's lifetime passes, or the session is archived. An idle (paused) run can move to ended too. Examples are the agent stopping it and the session being archived.